**My router picks a fresh tool set for each request. Is that a problem once a server tool call is in flight?**

*Claude API, mixing `web_search` with tools from an MCP server.*

It is. A server tool is still waiting to run while its `server_tool_use` or `mcp_tool_use` block has no result block, and the follow-up request must still define that tool. If your router drops it, you get `was found without a corresponding ... block`, with a message that ends in ``but no `<name>` tool was provided`` (where `<name>` is the tool's name, such as `web_search`) or in `is not available after the last message`.

Bypass the router for that follow-up. Send the same `tools` array as before, and for an MCP tool send the same `mcp_servers` as well.